# Review notes: a CI job that runs Claude Code plugin evals

The pull request adds this step, and it also sets very low `max_turns` and `timeout_seconds` values in every case "to keep the bill down":

```bash
claude plugin eval . --json
```

The description adds that a rate-limited suite can be detected because it will be marked `partial`.

**Comment 1: cost control is in the wrong place.** Per-run limits should fit the task. To cap what the suite spends, pass `--max-cost-usd` as the ceiling and give the cases the turns and seconds they need:

```bash
claude plugin eval . --json --max-cost-usd 5
```

**Comment 2: the `partial` check will miss limit errors.** When runs end on a usage-limit or rate-limit error midway, the suite still completes and does not get the `partial` mark. What does happen is that those runs score 0 with no grading and the command exits non-zero. Watch the exit code and the stderr warning "ended on an API error and scored 0 without grading".

**Comment 3: write down the recovery step.** After such a failure, the suite should be run again once the limit has reset. If it needs to stay under the limit, `--runs 1` or a `--case` filter reduces the number of model calls.

**Comment 4: confirm the Claude Code version on the runner.** `claude --version` shows it, and plugin evals need v2.1.269 or later. Before v2.1.299, a run that ended on an API error was graded on the output it had produced, so the zero-score behavior in comment 2 does not describe those older versions.